**Streamed, capped at 64000 tokens, and matched in effort**

Three properties hold for each request a subagent makes in Anthropic's Python orchestration mode example for the Claude API. The reply is streamed and then collected as one finished message. Output may reach 64000 tokens. Effort equals that of the main loop, because both read the same `EFFORT` constant. In code, these come from `max_tokens`, `output_config` and the pairing of `client.messages.stream` with `get_final_message()`:

```python
EFFORT = "xhigh"

with client.messages.stream(
    model=model,
    max_tokens=64000,
    output_config={"effort": EFFORT},
    messages=messages,
) as stream:
    response = stream.get_final_message()
```